**Drafting our runbook: which Claude Console tasks on Claude Platform on AWS should be marked "Admin only"?**

Of the two Claude Console roles, Admin and Developer, these areas require Admin:

- The **Logs** page.
- The **Compliance** page, where the Compliance API is turned on.
- The **HIPAA compliance** card, which is for organizations with an active private offer.

Several actions also need Admin on pages that are otherwise available:

- Registering AWS KMS keys.
- Requesting higher rate limits.
- Setting monthly spend limits.
- Creating, renaming, or archiving workspaces from the Claude Console.

Your runbook should tell people to select **Admin** at sign-in on the Claude Platform on AWS page of the AWS Console before they attempt any of these.